**Listing telemetry destination workspaces when we're on AWS**

*My team uses Claude Platform on AWS. Do I just send a bearer API key to api.anthropic.com, or does the request look different for us?*

It looks different. On Claude Platform on AWS, the List Telemetry Destination Workspaces call (a beta organization endpoint) goes to a regional AWS host and is signed with SigV4, AWS's request-signing scheme:

```bash
curl https://aws-external-anthropic.$AWS_REGION.api.aws/v1/organizations/telemetry_destinations/$DESTINATION_ID/workspaces \
    -H 'anthropic-version: 2026-10-21' \
    --aws-sigv4 "aws:amz:$AWS_REGION:aws-external-anthropic" \
    --user "$AWS_ACCESS_KEY_ID:$AWS_SECRET_ACCESS_KEY" \
    -H "x-amz-security-token: $AWS_SESSION_TOKEN" \
    -H "anthropic-workspace-id: $ANTHROPIC_AWS_WORKSPACE_ID"
```

`--aws-sigv4` names the region and `aws-external-anthropic`, while `--user` supplies the access key ID and secret access key. The session token goes in `x-amz-security-token`, and `anthropic-workspace-id` carries your workspace ID. `$DESTINATION_ID` is the destination's `tdst_...` ID.